**Managed settings for Claude Code on Claude for Government devices**

Managed settings are the device-level configuration that connects the Claude Code command-line tool (early access) to Claude for Government. Every macOS, Windows, or Linux device needs them, and their job is to send users to the agency's Claude for Government sign-in. They are separate from the organization's Claude Code settings, which administrators set on the **Config** page.